Idle sessions can be permanently deleted minutes after Claude Desktop restarts with `bootstrapEnabled` set to `false`, even ones that your bootstrap server (the hosted configuration endpoint) preserves, for example under a legal hold. The cause is a retention period left in the device profile, whether new or predating the outage. Omitting it from a `.reg` file doesn't clear it on Windows, so delete the registry value as well. Server-defined periods resume once the app is back on the server. The keys to strip are `codeSessionRetentionDays`, `chatSessionRetentionDays`, and `taskSessionRetentionDays` or its earlier name, `coworkSessionRetentionDays`.